**When Claude Cowork needs a website, does it hijack my browser and mess with my open tabs?**

Claude Cowork has its own built-in browser for this. When a task requires opening a site, reading a page or filling a form, Claude opens a browser in the Cowork side panel instead of using yours, and you can keep working in the meantime. The built-in browser needs no installation. It is also kept separate from your own browser, including your logins and your tabs, so the pages Claude visits for those web tasks open in its panel rather than among the tabs you have open.